The forward proxy's address is what keeps a Claude Enterprise MCP tunnel client connected once direct traffic to Anthropic is blocked. A client without that address depends on the direct route and is cut off when the egress policy or the network team closes it. If the tunnel stack is already running, ask the network team to leave the direct route in place until the tunnel client's `doctor` check, which shows how the client connects, has passed.